Kwame, a junior developer, gives Claude Code a finish line for the auth tests and then, a few minutes later, a second one for the lint step. He expects both to be pursued and is surprised that the first has disappeared.

In Claude Code, `/goal` sets a completion condition that Claude keeps working toward, and only one goal can be active per session. Setting a new goal replaces the active one. To pursue both outcomes, Kwame writes them into a single condition.

The same command sets, checks and clears the goal, depending on its argument:

```text
/goal all tests in test/auth pass and the lint step is clean
/goal
/goal clear
```

The first line sets the goal, the bare `/goal` shows its current state, and `/goal clear` removes an active goal before it resolves.